One developer writes code in Cursor in the morning, uses Claude Code in the afternoon, and sometimes tries Gemini CLI. He wants the notes from his team's planning calls to be reachable from each of them without building a separate integration.

Minutes Conversation Memory, a plugin in the Claude marketplace, saves its output as structured plain markdown in one folder:

```
~/meetings/
```

Policy-aware local tools expose those files to Claude Desktop, Claude Code, Codex, Gemini CLI, Cursor, OpenCode, Pi and MCP-compatible clients. "Policy-aware" means the tools apply the plugin's access rules, for example by leaving restricted meetings out of agent results by default. The listing states that no proprietary SDK and no API key are needed, so all three of the developer's tools can draw on the same markdown.